If an employee linked their work Gmail to a personal Claude account before the company enabled its connector domain restriction, that link stays connected afterward. Existing connections aren't removed, because Claude applies the restriction only when someone attempts a new connection with a verified-domain address from outside the organization. Admins on the Claude Enterprise plan should expect this behavior from "Restrict verified-domain connectors to your enterprise."